**Lookup exercise: which Go field links one Managed Agents event to another?**

Several Claude Managed Agents (beta) events make sense only alongside a related event. This exercise uses the Go SDK's field names and gives the JSON names in parentheses. The `workflow_run.*` events arrive on the stream of a session whose agent has dynamic workflows turned on.

*You receive `workflow_run.created`. What do you keep?* Keep `WorkflowRunID` (`workflow_run_id`), along with `Name`, `Description` and `Phases`, the phases declared for the run. Expect a status event afterward, but do not block on it: after an interrupt it might not come.

*You receive `workflow_run.phase_started`. Which fields place it?* `WorkflowRunID` identifies the run, and `WorkflowRunPhaseID` (`workflow_run_phase_id`) identifies the phase that the run entered.

*What is extra on `workflow_run.phase_ended`?* It marks the run leaving a phase, has both of those IDs, and adds `PhaseStartedID` (`phase_started_id`).

*A `workflow_run.error` has `WorkflowRunID` equal to `""`. Is decoding broken?* No. The JSON value is `null` when no run was created, and Go presents that as an empty string. The event covers starts that the server refused as well as errors of real runs, and the details are in `Error` (`error`).

*Your stream opted in to previews with `EventDeltas`. How do fragments find their event?* `event_start` announces an event that has started generating and carries its `Type` and `ID`. Each `event_delta` brings incremental content and points to the previewed event through `EventID` (`event_id`). Both types are stream-only, so neither can be fetched later from the session's event history.